An AI assistant that needs to work with the Drafts app on macOS can do so through a Model Context Protocol (MCP) server that uses AppleScript to communicate with the app. That server shares the app's name: it is called Drafts, and it appears among the plugins in the Claude marketplace on claude.com. macOS is the platform its listing names.